# Worked example: reading content deltas and a usage object in the Claude Messages API

The Claude Messages API defines `RawContentBlockDelta` as a union of five content block delta types: `TextDelta`, `InputJSONDelta`, `CitationsDelta`, `ThinkingDelta` and `SignatureDelta`. The values below are made up for illustration.

Suppose a program receives this object:

```json
{"type": "text_delta", "text": "Hello"}
```

The type `"text_delta"` identifies a `TextDelta`, whose content is the `text` string. A second object arrives:

```json
{"type": "input_json_delta", "partial_json": "{\"tab_id\":"}
```

Here `"input_json_delta"` marks an `InputJSONDelta`, so the program reads the `partial_json` string. Had the type been `"citations_delta"`, the object would be a `CitationsDelta` and the field to read would be `citation`.

Next, consider a `MessageDeltaUsage` object, which reports usage:

```json
{
  "cache_creation_input_tokens": 0,
  "cache_read_input_tokens": 1200,
  "input_tokens": 50,
  "output_tokens": 300,
  "output_tokens_details": null,
  "server_tool_use": null
}
```

Every token count here is cumulative. The object says that no input tokens went to creating a cache entry, 1,200 input tokens were read from the cache, 50 input tokens were used, and 300 output tokens were used. Code that parses it must allow null in `input_tokens`, `cache_creation_input_tokens` and `cache_read_input_tokens`, none of which goes below 0. It can rely on `output_tokens` being a number. The `server_tool_use` field is null in this case. Its other possible value is a `ServerToolUsage` object, which gives the number of server tool requests.